`output_format` is no longer a parameter of `client.beta.messages.create()` in version 1.x of the `anthropic` Python SDK. A JSON schema dict that 0.x code passed there now goes under the `format` key of `output_config`. In the example, `Order` is a Pydantic model. Handing the class itself to `client.beta.messages.parse()` is usually the better rewrite.

```python
# 0.x
client.beta.messages.create(..., output_format={"type": "json_schema", "schema": Order.model_json_schema()})

# 1.x
client.beta.messages.create(..., output_config={"format": {"type": "json_schema", "schema": Order.model_json_schema()}})

# 1.x, usually better
client.beta.messages.parse(..., output_format=Order)
```